Theatre technicians ask their assistant to render a lighting preview for a full act, which takes minutes. During that time they would like it to pull up the prop list, say what is under way, and take the stage manager's next question. The developer's loop gives every call exactly one answer, so nothing moves.

An ordinary tool call on the Claude Messages API does get a single result, and the conversation halts until it arrives. Async tools let a call receive more than one. The app first sends a `tool_result` with `status: "running"`, and the rendered preview follows in a later `tool_result` for the same call.

Between the two, a supported model such as Claude Sonnet 5.6 can do all three things the technicians want: call other tools like the prop lookup, tell the user what is happening, and respond to the user's next message.